**FAQ: Running MCP Tunnel Setup More Than Once**

These answers cover the setup component in a Docker Compose deployment of MCP tunnels on Claude Platform (research preview) that uses programmatic access, meaning authentication through Workload Identity Federation.

*What exactly runs?* The `setup` service sits under `profiles: ["setup"]` and is started with:

```bash
docker compose run --rm setup
```

It uses the `us-docker.pkg.dev/anthropic-public-registry/images/mcp-proxy` image with `entrypoint: ["/setup"]`, mounts `./data:/data`, and executes `init --api-url=https://api.anthropic.com --output=dir:/data --token-version=1`.

*I ran it twice by accident. Do I have two tunnels?* No. `setup init` is idempotent over `data/`. A repeat run picks up the tunnel ID and CA already saved there, and it never creates a second tunnel.

*What decides whether setup creates a tunnel or attaches to one?* The `TUNNEL_ID` variable. Unset, the component creates a tunnel for you. Set to a `tnl_...` value, it attaches to that existing tunnel from the Claude Console.

*Where does an automatically created tunnel end up?* In the workspace that setup uses. That is the organization's default unless you export `ANTHROPIC_WORKSPACE_ID=wrkspc_...`, which you need when the federation rule is scoped to a different workspace.

*When is a new CA produced?* In two situations only: `data/` is empty, or `TUNNEL_ID` has changed. Setup then generates and registers a fresh CA.

*Is there a limit on that?* Yes, the cap is two active certificates. If both slots are taken, revoke one certificate in the Console before running setup with an empty `data/` or a changed `TUNNEL_ID`.